Storage setup for an Enterprise Frontier Safeguards (EFS, beta) platform on Claude models on Google Cloud (Google managed) has two parts. First the platform creates its buckets, plus an encryption key if it wants one, in Google Cloud. Next it tells Anthropic to use them. Before anything is created, three services have to be on in every project that will hold a bucket or key:

```bash
gcloud services enable \
  storage.googleapis.com cloudkms.googleapis.com iam.googleapis.com \
  --project=BUCKET_PROJECT_ID
```